A real-estate chatbot rebuilds its system prompt with the current date on every turn. It has seen no errors, yet a sibling service on Claude Fable 5.2 gets a 400 for the same habit. The developer wonders which behavior to trust.

Both are consistent with preserved thinking on Claude Platform, which compares each `thinking` block's `signature` with the system prompt, tools and messages sent. A request that leaves the `drop_block`/`error` field unset can get no dropped blocks and no 400 even though history was edited, so silence doesn't show that the app is clean.

Enforcement by default applies to the 5.6 models, Claude Fable 5.2, Claude Mythos 5.2 and, on the Claude API, Vertex and Foundry, Claude Mythos 5.1. In those cases a request that sends the beta header alone, with the field unset, still gets the 400.